Whether to retry, ask the user to re-authorize, or do nothing after an OAuth refresh problem in Claude Managed Agents vaults (beta) depends on the cause. A 5xx, a 429 or a network failure is transient and calls for waiting and retrying; it is reported as `unknown`. A lost grant or a 4xx rejection of the refresh needs the end user to authorize again, and shows as `invalid`. A working token requires nothing and reads `valid`. These values appear in the top-level `status` returned by `mcp_oauth_validate` for a stored `mcp_oauth` credential.